Three teams at an online course platform are about to add operations to one teaching-assistant agent on `claude-opus-5-6`. One reaches the student database, one reaches video file storage, and one reaches the grade book. All three proposed the name `fetch`, and the current plan is `fetch1`, `fetch2`, and `fetch3`.

Claude Managed Agents (beta) recommends meaningful namespacing for custom tools, the operations that developers define for an agent. When tools span several services or resources, put the resource at the front of the name. The teams would ship `db_query`, `storage_read`, and `gradebook_fetch`. Each name then says what it touches, and tool selection stays unambiguous as the library grows.

Two prefixes are off limits: a new custom tool name that starts with `mcp__` or `ant__` returns a 400 error, as does one that matches a built-in tool such as `read`.